Picture a streamed `write_file` call on the Claude API whose JSON has a quote left unescaped inside a value. The tolerant parser in the Python SDK may hand back a shortened or mistyped object and raise nothing. A loop guards against this by confirming that the input is a dict with string `path` and `contents`. On failure the tool stays unexecuted, and Claude receives a `tool_result` with `"is_error": True` whose content is keyed `INVALID_JSON`.

```python
args = block.input  # block is a tool_use block
valid = (isinstance(args, dict) and isinstance(args.get("path"), str)
         and isinstance(args.get("contents"), str))
if not valid:
    result = {"type": "tool_result", "tool_use_id": block.id, "is_error": True,
              "content": json.dumps({"INVALID_JSON": json.dumps(args)})}
```